An aquarium's education department has asked for an agent that writes tour scripts, and the lone developer is unsure what order to work in. His instinct is to open an editor first and test last.

Claude Managed Agents (beta on the Claude API and Claude Platform on AWS, beta header `managed-agents-2026-04-01`) supports a route where code comes at the end:

1. Configure the agent in the Claude Console's visual builder, which walks through each field of the definition.
2. Try it in the Console's inline session runner until it works as expected.
3. Copy the agent ID and the environment ID from Console.
4. Reference both when creating sessions in code.

The last step in Python, with `client` as the SDK client and example IDs, looks like this:

```python
session = client.beta.sessions.create(
    agent="agent_01J8XkN5uT3vHpLqRfWdY2",
    environment_id="env_01K2mPsT7hNwR4jXuLvCqD8",
    title="Kelp forest tour",
)
```